A plant dashboard that works for whoever receives it, and whose numbers are all covered by the run's figures block, has to avoid reading the database at viewing time. Anthropic's Claude for Manufacturing plugin gets this result by doing all calculation in code during the run and baking the results into the HTML. Nothing is fetched when someone later opens the file. This static design is the rule for the Operations Command Center page of the morning-plant-pulse skill.